**The freshness line on the short Operations page**

The freshness line is the third part of the short Operations page made by the morning-plant-pulse skill in the Claude for Manufacturing plugin. It is one line, not a table, unless sources disagree. Two conditions add wording to it. With no plant profile, it ends "Times are plant local, assumed <zone>; no plant profile." When the day holds fewer shifts than most days, it says "Not a complete plant day: …" together with the shifts that are in.